Encryption alone doesn't put a Claude workspace under Zero Data Retention of this kind. When Anthropic keeps encrypted copies of a workspace's prompts and responses, as it does with Anthropic-managed storage on the default "Anthropic managed" option, that workspace is outside the offering. The requirement that it misses is a bucket in the customer's own cloud account. That bucket is mandatory for Enterprise Frontier Safeguards (EFS), which Anthropic offers in beta to eligible organizations.